Luis manages a recipe site where several people push changes every day. Last month a stray tag hid a popular page from search, and nobody noticed for a while. He wants a short check each morning on the pages that matter.

The `daily-ai-visibility-report` skill in Atlan's "AEO Skills: AI Visibility Audit and Reports" plugin for Claude gives that check. It rechecks the watched pages, meaning those on the user's watchlist, for blocked AI crawlers, noindex tags and weak answers. It then says what changed and names one thing to improve. The skill is meant for requests such as a daily AEO (answer engine optimization) or AI visibility report. Luis reads what changed on his watched recipes and has one named improvement to work on that day.